"Claude for Word: Turn a draft into a finished document with Claude" is a video tutorial on Claude Academy. It runs 7 minutes and covers Claude for Word, which works with the user directly in their document. The video shows how to start from a rough draft and turn it into a polished, finished document without leaving Word.